**Minimum fields for a `userConfig` option?**

*Can I get away with just a type? And can I add my own custom property for notes?*

No on both counts. In a Claude Code plugin manifest, `userConfig` lists the values the user is prompted for, and each one needs three fields:

- `type`: `string`, `number`, `boolean`, `directory` or `file`
- `title`: the label in the configuration dialog
- `description`: the help text displayed under the field

Each option is also a strict object. Any key that Claude Code doesn't recognize makes the manifest fail validation, so a homemade notes property will be rejected. If the note is meant for the user, it belongs in `description`.